**Questions to settle after a Claude Code proxy passes its setup checks**

How do runners register, through the proxy or directly? Which paths go around the proxy? What limits apply to git and GitHub? How does Kubernetes fit in? A team whose Claude Code self-hosted runners already send session traffic through its own proxy meets these four questions on the way to production. Together they make up production deployment of the self-hosted Agent Proxy, which is in public beta. Hardening the runner fleet is a separate subject, part of deploying the self-hosted environment itself.